**Valid sandbox mount points for S3 skills on Bedrock**

`/mnt/workspace`, `/mnt/memory` and everything beneath them are off limits when an S3 skills folder is mounted for a Managed Agents agent on Amazon Bedrock. The mount point must still be under `/mnt/`, run to at most 1024 characters, and use only letters, digits, `.`, `_`, `-` and `/`. A segment (the text between two `/`, or after the last `/`) holds up to 255 characters and cannot be empty, "." or "..". A trailing `/` is not allowed. These rules govern `skills.s3_mount.mount_path` in the Anthropic Terraform provider's `anthropic_beta_bedrock_agent` resource.

```terraform
s3_mount = { mount_path = "/mnt/agent-skills", s3_uri = "s3://bucket/folder/" }
```